**OAuth discovery endpoints for a Claude MCP connector**

The discovery metadata check, step five of the diagnostic checklist for a Claude Model Context Protocol (MCP) connector, covers three well-known paths:

```text
/.well-known/oauth-protected-resource
/.well-known/oauth-authorization-server
/.well-known/openid-configuration
```

The first path must return `200` with valid JSON. One of the other two must also return `200` with valid JSON. Serving both of those is unnecessary, because either one satisfies the requirement on its own.